**Does Claude Code log it when a hook blocks something? Our managed release hook refused a call on 2.1.309 and I can't find any event for it.**

Claude Code records permission decisions once OpenTelemetry events are exported, which takes `CLAUDE_CODE_ENABLE_TELEMETRY` and `OTEL_LOGS_EXPORTER`. A permission decision event holds a timestamp, an allow or block verdict, and whether a hook made the decision.

Your version explains the missing event. Builds released before mid-November 2026, and 2.1.309 is one of them, leave no such record when a managed hook (one defined in managed settings) refuses a direct tool call. On those builds, the absence of a block event does not show that the hook let the call through.